# Annotated code: a "Turn finished" alert for Claude Code

This JavaScript hook, part of a Claude Code mod, alerts the user when the main conversation's turn ends without an interruption.

```javascript
on('turn.complete', ($, e, next) => {
  const isMainTurn = e.agentId === undefined && !e.isAborted
  const fallBack = () => $.ui.toast('Turn finished')
  if (isMainTurn) {
    $.ui.notify('Turn finished').then(sent => {
      const hasText = sent.isSent && sent.channel !== 'terminal_bell'
      if (!hasText) fallBack()
    }, fallBack)
  }
  return next(e)
})
```

**`isMainTurn`** combines two tests: `e.agentId === undefined` selects the main conversation, and `!e.isAborted` excludes interrupted turns.

**`$.ui.notify`** sends the alert from the user's terminal, outside Claude Code. No channel argument appears because a mod can't pick one, and delivery follows the user's `preferredNotifChannel` setting. That setting is also the only switch, as Claude Code doesn't cap how often a mod notifies. No `{ title }` is passed, so the mod's name becomes the title. A non-empty one would be displayed as given.

**`hasText`** is false when nothing was sent, and also for the `terminal_bell` channel, which rings without showing text. In either case a toast, a message inside Claude Code that disappears after a few seconds, takes over. `fallBack` is also the second argument to `.then`, so it covers a rejected call.

**`return next(e)`** doesn't wait for the notification. The user's `Notification` hooks run first and can take a while. They receive the type `plugin_notification` whenever the call reaches a running session, including when notifications are off (the `disabled` answer) or the session lacks a terminal (`no-surface`). They don't run for a call made before the session starts or while Claude Code is exiting. Claude Code leaves the calling hook out of that run, which keeps a notifying `classic.Notification` hook from being called again by its own notification.